**Word documents always go through the file download, right?**

*I've assumed anything a person uploads, Word files included, is a file attachment, so I send them all to Download file content. A reviewer flagged this. Who's correct?*

Your reviewer is. When claude.ai converts a document such as a Word file to text as it is added to a project, the Compliance API exposes the result as a `project_doc`, the attachment type for plain-text documents. Such an entry has an ID beginning with `claude_proj_doc_`, and its `mime_type` is always `text/plain`. The endpoint that returns its content is Get project document content. Download file content is for `project_file` entries. In a Claude Enterprise export, let each entry's `type` from List project attachments choose the endpoint.